The `[verify]` tag, defined in the use-case-triage skill of Anthropic's ai-governance-legal plugin (claude-for-legal repository), marks model-knowledge citations that are real but should be verified. The skill lists what belongs under it: specific delegated or implementing acts, regulator guidance, standards, effective dates, thresholds and post-2023 amendments. It is one of three tiers Claude is told to use for citations from model knowledge, alongside `[settled]` and `[verify-pinpoint]`.